Provisioning code that sets up Workload Identity Federation rules through the Claude Platform Admin API can handle `workspace:developer` and `workspace:inference` rules and no others. It cannot create or change a rule for tunnels (`workspace:manage_tunnels`), for flagged messages (`flagged_messages:read`), or for administration (`org:admin`). If a federation issuer backs even one rule outside the two workspace scopes named first, the code cannot update that issuer. These restrictions are attached to access tokens with the `org:admin` scope.